Trimming a request down to the essentials, the developer of a gym-membership portal is about to delete the `tools` line. The portal only asks Claude for an Excel attendance sheet, so a tool for running code looks unrelated.

That line has to stay. The request uses Agent Skills, the pre-built document expertise listed in `container.skills`, and Skills in the Claude Messages API require code execution. Claude creates the file by running the Skill's code. Two parts of the request meet the requirement: `tools` enables the code execution tool, and `model` names a model that supports that tool.

```python
response = client.messages.create(
    model="claude-opus-5-6",
    max_tokens=16000,
    container={
        "skills": [{"type": "anthropic", "skill_id": "xlsx", "version": "latest"}]
    },
    messages=[{"role": "user", "content": "Create a monthly attendance spreadsheet"}],
    tools=[{"type": "code_execution_20260521", "name": "code_execution"}],
)
```

If the portal later moves this Python SDK call to another model, that model also needs code execution tool support.